**Questions about email addresses and Claude accounts**

*I signed up for Claude in a web browser. Will the account work on my phone?*

Yes. Enter the email address you normally log in with when you open the Claude mobile app, and you reach the same account. Matching the address is how a Claude account is used on several devices.

*I can't remember which address I used. Where can I see it?*

If you are still logged in to Claude for iOS, open the side menu and tap the gear or your initials at the bottom. The address is shown under Settings.

*My individual account and my Team or Enterprise account share one address. How do I move between them?*

Click your initials in the bottom left corner and pick the account you want. A check mark shows which one is active.

*What if the two accounts use different addresses?*

Switching through the initials menu applies to accounts on the same address. With different addresses, log out and then log in with the other one.

*I entered my work address and no login email came. What now?*

Business, government and .edu addresses may require the IT department to adjust email security settings. On your side, search spam and junk for messages from @mail.anthropic.com, check what the mail server has quarantined, add @mail.anthropic.com to your whitelist, and attempt the login again after a few minutes.